If you built a Claude plugin on a Team or Enterprise plan and want to see how much your organization uses it, the numbers on its page come from the published copy, and they appear when that copy is live in the organization. Someone who received a plugin through sharing sees no such numbers on its page. These are the organization usage figures, which include **Adoption** and **Activity**.